**I'd like to use PDF Tools from Cowork through a remote connector. That's included, isn't it?**

No. The Claude marketplace listing for PDF Tools says the package "does not yet include a remote Claude/Cowork connector." What it targets today is Claude Desktop and other local MCP hosts, the applications on your own machine that run the plugin. To read, fill, sign or reorganize PDFs with it, run it in Claude Desktop or another local host. The wording "not yet" describes the state of the package at the time of the listing.